**My budget is tiny. Surely Opus dialed down to `low` still beats a small model like Haiku?**

Not on Anthropic's internal defect-search benchmark, where models hunted 130 planted defects in a large Python corpus on Claude Managed Agents. Claude Opus 5.5 alone at `low` effort managed mean F1 0.489 for $38 USD per run. Claude Haiku 5.5 alone, at its default `medium` effort, scored 0.577 for $25 USD, so it was both better and cheaper. Claude Opus 5.5 recovered at higher effort: 0.827 for $200 USD at `medium` and 0.850 for $236 USD at `high`. Between those price points sat Claude Sonnet 5.5 alone at its default `high` effort, with 0.760 for $103 USD.